# Deleting a Bundle credential in Claude Tag

In the organization Claude Tag API, a beta part of the Claude API, a Bundle can hold credentials. A Bundle credential gives access to hosts, and Claude Tag sends it. The Delete Bundle Credential endpoint removes one:

```
DELETE /v1/organizations/claude_tag/bundles/{bundle_id}/credentials/{credential_id}
```

Two string path parameters identify the target, and their prefixes tell them apart. The `bundle_id` names the Bundle and starts with `capp_`. The `credential_id` names the credential and starts with `apc_`.

A deletion has three consequences. First, the credential and the host access that it gave are both removed, and there is no way to undo this. Second, the effect is not instant, because Claude Tag stops sending the credential within about a minute. Third, the effect stays on the Claude Tag side. The secret itself is not revoked at the service it belongs to, so an administrator who wants the secret invalidated has to revoke it at that service as a separate step.

Success comes back as HTTP 200 with a `BetaClaudeTagDeletedBundleCredential` object, which exists to confirm the deletion and carries two fields. The `type` field is the string `"bundle_credential_deleted"`, and `bundle_credential_id` is the identifier that the credential had:

```json
{
  "bundle_credential_id": "bundle_credential_id",
  "type": "bundle_credential_deleted"
}
```